**Claude as first reader for a legal team**

Much of what reaches a legal team is routine, yet it still has to be read closely. Claude can take the first read of an NDA, a vendor agreement, or a policy draft and measure it against the team's own playbook, meaning its standard positions and fallback clauses. It can quote the text behind each finding and say so when it finds nothing on a point. The decision remains with a lawyer, and on any question the playbook leaves open, the lawyer sets the position.

Four pieces of setup support this work.

*Connectors* give Claude access to tools the team already uses. With the document system connected, Claude can locate and read an agreement without anyone downloading it and uploading it again. The suggested sequence is the document system first, followed by wherever signed agreements are kept.

*Projects* hold the files and instructions a team reuses. Each chat started inside a project draws on them, so the playbook, the form agreement, and the fallback clauses do not have to be pasted in each time. One project might cover NDAs, another a single matter, and a third a policy area such as privacy.

*Skills* teach Claude to do one task the team's way. The Legal plugin supplies ready-made skills for in-house teams, covering contract review, NDA triage, and compliance workflows. After the plugin is added, typing / and a skill's name runs it in any chat, and the plugin can be customized to follow the team's process.

*Claude for Word* handles the redline. It works in the open Word document, and in tracked changes mode each edit appears as a revision to accept or reject in Word's native review pane.